Treating every Claude API response as final cuts an agent's task short in two situations. In the first, Claude is waiting for the application to run a tool before going on. In the second, the model has paused during an agentic flow and can be resumed. A Python loop tells them apart through the field that reports why generation stopped:

```python
if response.stop_reason == "tool_use":
    next_step = "execute the tool, then continue"
elif response.stop_reason == "pause_turn":
    next_step = "resume the model"
```

The `stop_reason` for the first is `tool_use`, and for the second it is `pause_turn`.